An engineer maintains a subtitle-translation pipeline that uses its Claude library in an unusual way, far from the common examples. Everything it calls is documented, so she plans to accept minor updates unattended and review only the big ones.

Her plan misses one exception in the versioning policy of the Anthropic Python SDK, the `anthropic` package for the Claude API. The SDK generally follows Semantic Versioning (SemVer), yet a backward-incompatible change may be released as a minor version when it isn't expected to impact the vast majority of users in practice. The test is how many users a change is expected to touch, so a project with uncommon usage could fall in the affected minority.

For the subtitle pipeline, she should write tests that cover the unusual code paths and run them against each minor release of `anthropic` before adopting it.